A hospital's facilities coordinator, Graham, wants to know how many machines needed repairs last year. He joined the equipment list to the repair log and counted rows, and the answer exceeds the number of machines the hospital owns.

His count has been inflated by the join. The `/validate-data` skill in the data plugin of Anthropic's knowledge-work-plugins repository describes join explosion, where a many-to-many join silently multiplies rows, and gives two habits that protect entity counts. First, always check row counts after joins. Second, when counting entities through a join, use `COUNT(DISTINCT a.id)` instead of `COUNT(*)`:

```sql
SELECT COUNT(DISTINCT a.id) FROM table_a a JOIN table_b b ON a.id = b.a_id;
```

`COUNT(*)` counts every joined row, so a machine with several matching repair records appears several times. Counting distinct ids counts each machine once.